**A crash risk from language settings on Android**

Language settings can put an Android app at risk of crashing when it is built with React Native and the Zoom Meeting SDK. The values to keep out are those that are partial or invalid. The Zoom plugin for Claude, published in the anthropics/knowledge-work-plugins GitHub repository, raises this in its common-issues troubleshooting guide and names the call that should never receive such language values: `updateMeetingSetting`.